A teacher who wants supplemental classroom resources, or help with differentiation, may be starting from a topic, from a skill or from a standard. One Claude marketplace listing on claude.com claims to cover all three starting points, inviting users to "Get quality supplemental resources and differentiation support for any topic, skill or standard." The plugin described in those words is Diffit.